**Maintenance Runbook for a Long-Running Pairwise Claude Eval**

This runbook covers a Python eval in which a Claude judge compares a variant's output with a frozen reference (an earlier version's outputs, saved to disk) and the report shows the variant's win rate.

**When the win rate sits near 100%**

The metric has stopped separating good variants from better ones.

1. Take the variant that saturated and freeze its outputs as a second reference.
2. Judge later variants against both references.
3. Carry both win-rate columns forward. Do not delete or overwrite the original reference.

**When verdicts fail to parse**

1. Look for a judge prompt that relies on "respond with only JSON". An unescaped quote in the explanation is enough to break that output.
2. Move the format into structured outputs by supplying a JSON schema in `output_config.format`.
3. Check `stop_reason` before parsing, because the deterministic parse applies when it is `end_turn`.

```python
import json

def parse_verdict(stop_reason, text):
    if stop_reason != "end_turn":
        return None  # record the case as ungraded
    return json.loads(text)
```

**When the app moves to a new model**

Compare the new model's name with the judge's. The exact model under test should not judge itself, so a match means picking another judge.

**When choosing a replacement judge**

| Model | Fit |
|---|---|
| `claude-haiku-5-5` | Cheap and fast enough for every pull request |
| `claude-sonnet-5-6` | Balanced middle |
| `claude-opus-5-6` | Worth the cost if a weaker judge would miss nuanced criteria |

The table applies equally to pointwise judges, which score a single output against a rubric.